**Do Claude API rate limits apply to each developer separately?**

*A few of us on the team call the Claude API under the same organization. I figured each person had their own limits. Is that how it works?*

No. Anthropic sets Claude API rate limits at the organization level, and usage tiers define what those limits are. The thing that holds a tier is your organization, and that tier determines the limits on requests per minute, input tokens per minute, and output tokens per minute. Each tier has different spend limits and rate limits. When your team plans how much traffic to send, work from the organization's limits, which appear alongside its current tier in the Claude Console.